A support engineer is looking at a Claude Managed Agents session that seems frozen: its work item shows `stopping`, and the conversation sits on a tool call that never returns. The session had been covered by a stop in openshell-policy, the reference in anthropics/claude-quickstarts, and the dispatcher refused to give it a worker.

That refusal has a cost at the Managed Agents API. The poller asks for a graceful stop of the refused session's work item, but no worker is left to finish it, so the item stays `stopping`. The session also stays parked on the tool call it was refused on. Waiting did not help in testing, where nothing queued the session again within nine minutes. Clearing this state is part of what `agentpolicy resume` does when the stop is lifted.